**Q: Someone on a review mentioned "self-preference" about our Claude API eval. What is it, and what should I change?**

It concerns LLM judges, meaning models that score other models' outputs. A judge that belongs to the same model family as a model under test tends to prefer outputs resembling its own. That tendency is self-preference, and it can tilt a comparison toward the judge's relative.

There are two responses. First, avoid using the exact model under test as its own judge. Second, for close calls, consider a judge from a different model family, or a small jury of judges. The first is the baseline precaution. The second is an option to weigh when the variants you are comparing land near each other.